# How to get access to Enterprise Frontier Safeguards

Enterprise Frontier Safeguards (EFS) is in beta. It provides Zero Data Retention (ZDR) for eligible organizations, and it is governed by your agreement with Anthropic, such as the Commercial Terms of Service, the Service Specific Terms and the Internal use only terms.

## Through the Claude Console

1. Open the Programs page at `https://platform.claude.com/settings/programs`. If **Enterprise Frontier Safeguards** is missing from it, submit an application for EFS.
2. Wait for Anthropic to confirm that your organization is eligible. An Organization Admin then returns to the Programs page and accepts the terms.
3. Work through the EFS setup guide written for your platform.

## Through another channel

Two platforms use a different route:

| Platform | Who provides access |
|---|---|
| Claude Models on Google Cloud (Google managed) | Your Anthropic account team |
| Amazon Bedrock | AWS |

## Turning it on

On Claude Platform, you enable EFS workspace by workspace, so there is no need to move the entire organization. Workspaces you leave alone keep their current arrangement, and that includes those on Legacy ZDR.

If you have Legacy ZDR on Claude Platform on AWS or on Claude Models on Google Cloud (Anthropic managed), make a new workspace and select **Enterprise Frontier Safeguards** during creation.

Coverage begins when the configuration takes effect. Anything written before that point stays in its original location until it expires.